# How to Take an MCP App from Idea to Directory Submission

These steps follow the `build-mcp-app` skill, version 0.1.0, from the `mcp-server-dev` plugin in Anthropic's anthropics/claude-plugins-official repository. The skill adds inline UI widgets, including forms, pickers, dashboards and confirmation dialogs, to an MCP server.

1. **Settle deployment first.** Run the `build-mcp-server` skill to fix the deployment model, then move to `build-mcp-app`. Developers who already know they want widgets can begin with `build-mcp-app`.

2. **Find a reason for the widget.** Most tools do well returning text or JSON. A form is warranted when Claude can't reliably infer structured input, and a picker or table when Claude can't rank a list of files, contacts or records. Destructive or billable actions justify a confirm dialog, spatial or visual output (charts, maps, diffs, previews) a display widget, and a long-running job the user wants to watch a progress or live status view. Absent these signals, the skill says to stay with text, which is quicker to build and quicker for the user.

3. **Rule out elicitation.** This spec-native way of gathering input needs no UI code and runs in any compliant host. If the need is a yes/no answer, a pick from a short enum, or a flat form (name, email, date), use elicitation.

4. **Test in the real host.** Add the server to claude.ai as a custom connector, through a Cloudflare tunnel for local development, so that the actual iframe sandbox and the host-supplied `hostContext` are exercised.

5. **Prepare the submission.** Directory listing requires OAuth or authless (`none`) authentication, tool `annotations`, and 3–5 PNG screenshots. A server using a static bearer token can be deployed privately but is blocked from listing.